The `Agent` tool is how Claude invokes subagents, the separate agent instances that handle focused subtasks, in the Claude Agent SDK. A code-review setup with a reviewer and a test runner includes `"Agent"` among its auto-approved tools. In Python that list is the `allowed_tools` argument of `ClaudeAgentOptions`, and TypeScript takes the same array under the name `allowedTools`.

```python
from claude_agent_sdk import ClaudeAgentOptions

options = ClaudeAgentOptions(
    # Auto-approve these tools
    allowed_tools=["Read", "Grep", "Glob", "Agent", "Bash(npm test *)"],
)
```